Reading gateway logs after a configuration change, a network engineer notices that some desktop requests now include extra data: folder paths, rules and a user name. She wants to know which requests carry it.

The data comes from `inferenceGatewayAutoModeServerChecks` (**Server-side Auto mode checks**, since version 4.16336.0) in Claude Desktop on 3P, a boolean key that lets the provider check risky actions. While it is on, Auto requests and Claude tab Manual requests carry an `anthropic-beta` value and `safeguards`, the session details she saw.

The set of requests can grow. Anthropic's built-in check of risky actions will end, and after that, wherever Auto mode is allowed, other modes can send both items too, for browser actions. Her gateway must forward them unchanged. The key is deprecated for Auto mode in favor of **Allow Auto mode**.